**Q: We like the Haiku line and run on a few different clouds. Can any Haiku model loop over our tools in code instead of going back to the model for each call?**

One can: Claude Haiku 5.5. It's the sole Haiku model listed for programmatic tool calling, in which Claude writes code that calls your tools inside a code execution container. You can use it in the Messages API on all four supported platforms: the Claude API, Claude Platform on AWS, Claude Models on Google Cloud (Anthropic managed), and Microsoft Foundry (hosted on Anthropic).

The feature requires code execution tool version `code_execution_20260120` or later. Watch out for Claude Haiku 4.5, which accepts those tool versions yet doesn't support programmatic tool calling.